**Q: I'd like the oncall-kit agent to apply mitigations automatically. Where do I list the actions it's allowed to take?**

Nowhere, because there is no allowlist to configure. During the Interview phase, Anthropic's `oncall-setup` skill has Claude state a read-only contract once so the team knows it: the on-call agent never changes the state of any monitored system. Its only outputs are messages, log entries, proposed PRs and pages. This is delivered as a statement, not a question the team answers.

Automated mitigation falls outside the kit's scope. The skill says teams that want it should design it separately, on an accountable human identity.